**Reference card: which self-hosted Managed Agents settings have an environment variable**

A self-hosted Claude Managed Agents server reads settings from one YAML file: `compose.config.yaml` on Docker Compose, or the Helm chart's `server.config` value on Kubernetes. Some keys also have an environment variable, and others are file only. On the Compose stack, avoid setting a variable for a setting that belongs in the file unless instructed to.

**File only**

- `compaction.triggers`: per model ID, the token count of context at which a turn compacts its history. It defaults to roughly 90% of each model's context window, can't go below `50000`, and accepts only models that support compaction.
- `pricing.models`: per model ID, `input` and `output` prices in US dollars per million tokens, used to compute session cost for budgets. Anthropic's list prices as of the server's release are the defaults, and unlisted models retain them.

**File key with a variable**

| Key | Variable | Default |
| --- | --- | --- |
| `pricing.session_runtime_per_hour` | `CMA_PRICING__SESSION_RUNTIME_PER_HOUR` | `"0"` |
| `console.serve` | `CMA_CONSOLE__SERVE` | `true` |
| `limits.max_model_request_bytes` | `CMA_LIMITS__MAX_MODEL_REQUEST_BYTES` | `67108864` |

The first is the hourly US dollar price of a running session, which also feeds the cost used for budgets. Prices in the file are always quoted. The second turns serving of the console on your server on or off. The third caps the message bytes of one model call at 64 MiB; the session ends if dropping images and PDFs and then summarizing can't bring messages under it, and it should go up only for a model gateway that takes larger calls.

```yaml
pricing:
  session_runtime_per_hour: "0.10"
console:
  serve: false
```